Which earlier computer use version goes with Claude Haiku 4.5? It shares one with Claude Sonnet 4.5, Claude Opus 4.1, Claude Sonnet 4, and Claude Opus 4. Those four companions have been retired on Anthropic-operated platforms, while partner-operated platforms decide retirement timing for themselves. The shared version of this desktop-control tool is in beta, it is named `computer_20250124`, and each request that uses it needs the `computer-use-2025-01-24` beta header.